# Design note: three choices when rolling out Claude's Microsoft 365 connector

This note is for admins introducing the connector to members who have work or school accounts in a Microsoft Entra tenant.

**Search scope.** The connector lets members search SharePoint, OneDrive, Outlook, and Teams from Claude. An organization that also connects other services doesn't have to treat Microsoft 365 separately. When enterprise search is enabled, it can query Microsoft 365 next to the other connected services, so one search spans Slack, Google Workspace, Microsoft 365, and more.

**Read-only or write.** The integration can't modify anything until an Entra admin grants write scopes, and write tools must also be enabled for the organization. After that, Claude can send email, handle drafts and calendar events, update mailbox settings, and create or update OneDrive and SharePoint files. In Microsoft Teams it can post or reply in channels, send chat messages, and open new chats for the user. Two limits remain in place: each action is bounded by the member's existing Microsoft 365 permissions, and Teams settings and permissions are out of Claude's reach.

**Conditional Access fit.** Review the tenant's Entra sign-in policies before launch, because the connector's server-side requests come from Anthropic's IP ranges. A policy that allows only your own network, or that enforces a sign-in frequency, blocks those requests for all members. Exempting the two Claude applications doesn't solve this alone, and Anthropic recommends exempting its IP ranges as well, which lifts the policy for all members' connector activity. Device compliance policies are the exception: the IP exemption would disable the device check for the connector, so blocked members should instead reconnect from a device that meets the policy.